Among the retired models for which Anthropic recommends `claude-opus-4-8` is one whose deprecation notice went out on June 30, 2025. Developers had until January 5, 2026 to migrate, the date on which the model was retired on the Claude API and other Anthropic-operated platforms. Since then, a Messages API request for it on the Claude API gets a 404 `not_found_error`. The model is Claude Opus 3, whose ID is `claude-3-opus-20240229`.